The home directories on a university lab's shared workstations have a small disk quota, and Tomás, the administrator, notices that students' saved Claude Code conversations count against it. He was about to write a nightly job that copies the files to a larger disk.

Claude Code has a setting for this: the `CLAUDE_CONFIG_DIR` environment variable moves its storage, including session transcripts, off `~/.claude`. Transcripts are the JSONL files in which Claude Code continuously saves each conversation, by default at `~/.claude/projects/<project>/<session-id>.jsonl`.

Tomás sets the variable to a directory on the larger disk when Claude Code starts:

```bash
CLAUDE_CONFIG_DIR=/srv/lab-storage/student1 claude
```

The path is his own choice. It is configured as an environment variable, and with it set, the session's transcripts are written under that directory instead of under `~/.claude`.